**Supplying a prompt from a file or inline**

To have Claude Code read its prompt from a file during a GitHub Actions run, put the file's path in the `prompt_file` input under `with:`. To write the text in the workflow itself, use the `prompt` input there instead.

```yaml
- name: Run Claude Code with prompt file
  uses: anthropics/claude-code-base-action@beta
  with:
    prompt_file: "/path/to/prompt.txt"
    claude_args: '--allowedTools "Bash(git:*),Read,Glob,Grep"'
    anthropic_api_key: ${{ secrets.ANTHROPIC_API_KEY }}
```

Both inputs belong to the Claude Code Base Action, which a step references as `anthropics/claude-code-base-action@beta` on its `uses:` line.